Anthropic's ppt-template-creator skill, in the financial-analysis plugin of the anthropics/financial-services repository, lists five "PPT-Specific Rules for Generated Skills". A skill it builds from a PowerPoint template must bundle the template in `assets/`, keep its SKILL.md self-contained, use no manual bullets, delete existing slides first, and document placeholders by `idx`. The rules apply to the reusable skills it generates, since ppt-template-creator produces skills rather than presentations.